The Defender Advantage Fund (0xDAF), Anthropic's $35 million Claude credit fund for open-source security, directs its grants at three areas. The first is patching live vulnerabilities in widely used projects. The second is automating scanning and patching in ways other projects can replicate. The third is helping projects pursue more ambitious security approaches that make them resistant to whole classes of attack. Anthropic named these areas when it launched the fund on August 21, 2026.